**Q: What does Claude do to keep a month of social captions sounding like the same person, and what happens if I say one sounds off?**

The social-content-engine skill in Anthropic's small-business plugin gives Claude two habits against caption voice drift, the slide toward generic marketing copy over a long drafting pass. Before drafting, Claude is to anchor on 2–3 voice markers from the brief, such as "casual, friendly, uses light humor". Then, before writing each new caption, it is to re-read the first draft caption. If the owner flags a voice mismatch on any caption, Claude is told to re-read that caption and flag it as the recalibration point for the remaining drafts.